**Q: My prompt is very explicit about what Claude should do. Can I just point computer use at my own laptop's desktop?**

That's risky, however clear the prompt is. With computer use through the Messages API, Claude acts on whatever is on the screen. Text in a web page or an image can override your instructions or lead Claude into mistakes. The way to limit how much harm one wrong action can do is to run the desktop in a dedicated container or virtual machine that holds only what the task needs. If the job is exporting files from one desktop app, put that app in its own container or VM and keep the rest of your laptop's contents out of it.